A coding agent for a mobile team loops through tool calls: it reads files, runs tests, and sends the results back. Midway through a loop, the developer told Claude to lower its effort, yet the following replies to test output didn't use the new level.

This is expected with per-message effort, the Claude API beta (header `mid-conversation-output-config-2026-07-01`) that sets effort through an empty `system` message carrying `output_config.effort`. The new level starts at a `user` turn with new input. A turn containing nothing but `tool_result` blocks, which return tool output to Claude, does not count as new input. The change inserted mid-loop therefore waits until the engineer types the next request.

Once it starts, the level persists until a later message changes it. The agent doesn't need a fresh effort message each turn, but it does need another one to go back up.